Both halves of a dynamic workflows integration on Claude Managed Agents (beta) are covered by the SDK's own types: the configuration sent when defining the agent, and the `workflow_run.*` events of its runs. Every one of those events is typed in the SDK release that adds dynamic workflows, so those types are the ones to use. For the configuration, the `multiagent` block whose `type` is `multiagent_20261001`, Python and TypeScript developers use `BetaManagedAgentsMultiagent20261001Params`.